An impatient web developer pressed Ctrl-C while a scripted review was waiting on results. She plans to rerun the same command and pick up where it left off.

Claude Code's `claude ultrareview` subcommand doesn't resume. It launches ultrareview, a research-preview review in the cloud, and waits for the findings. If it exits before they arrive, those findings never reach her terminal, even though the review may still be running in the cloud. Running the subcommand again starts a brand-new review, which uses another free run or bills as usage credits, typically $5 to $25. A timeout has the same effect, so she should let the command finish and, if needed, raise the wait above its 45-minute default:

```bash
claude ultrareview --timeout 60
```